At a library makerspace, a kiosk lets visitors type "There's a syntax error in my primes.py file. Can you help me fix it?" The developer shows the first API reply as the final answer, and visitors see no fix.

That reply is only the opening step. With the text editor tool provided through the Messages API, `claude-opus-5-6` answers this prompt with `"stop_reason": "tool_use"` and a request to look at the file:

```json
{
  "type": "tool_use",
  "id": "toolu_01AbCdEfGhIjKlMnOpQrStU",
  "name": "str_replace_based_edit_tool",
  "input": {"command": "view", "path": "primes.py"}
}
```

The tool runs client-side, so the kiosk must read `primes.py` and send its contents back in a `tool_result` block. Once it has the code, Claude spots the missing colon and issues a `str_replace` command, which the kiosk also has to apply.